Some companies that serve Claude to their own customers through Amazon Bedrock offer Enterprise Frontier Safeguards (EFS), which keeps retained prompts and responses in customer-controlled storage, to only part of their customer base. For the end customers outside EFS, such a platform can skip creating a Bedrock project. Projects are what separate EFS end customers from one another inside the platform's AWS account, and a customer without EFS is served without one.